**One tool gets mixed up with another, and a third is ignored entirely. Same root cause?**

*Claude API beginner here. `send_sms` is called instead of `send_email`, and `run_task` is never used.*

Treat these as two problems.

The mix-up likely comes from ambiguous descriptions. Sharpen them so that each states when to use the tool, not only what it does. For example, say which situations call for a text message and which call for an email.

The ignored tool likely has a name collision or an overly generic schema. Scan your tool list for a second `run_task`, then add `input_examples` to make the intended use concrete.